**Q: Why does the litigation-legal setup end by offering to show what it can help with? And does everybody get that?**

The offer, "Want to see what I can help with?", comes after the practice profile is written. According to the cold-start-interview skill of the litigation-legal plugin (anthropics/claude-for-legal), it addresses two problems at once: the cold-start problem, where the user doesn't know what to do first, and the value-prop problem, where the user doesn't know what the plugin can do. If you accept, Claude shows a specific list of what the plugin does best, such as matter intake and deposition outlines, instead of a generic template. Not everyone sees it. Claude skips the step when the user already named a concrete first task during the interview.